**Q: What does the Anthropic C# client do with a streamed event whose name it has never seen?**

It yields the event to your code, provided you run version 12.59.0 or later. That release of the Anthropic C# SDK, dated 2026-10-20, changed the client so that it yields server-sent events with unrecognized event names. Server-sent events are named events that a server streams over an HTTP response, and an unrecognized name is one that your SDK version does not know.

The practical consequence is that code consuming a stream on 12.59.0 or later can receive an event outside the set of names it expects. Give your handling logic a path for such events instead of assuming that every yielded event has a familiar name.